**Q: The rust-analyzer-lsp plugin for Claude Code covers `.rs` files, right? Or does it list other file types too?**

You have it right. The README for rust-analyzer-lsp, the Rust language server plugin for Claude Code in Anthropic's anthropics/claude-plugins-official repository, names exactly one entry under its supported extensions: `.rs`. No other extension appears in that list. Rust source files ending in `.rs` are therefore the files for which the plugin is documented to give Claude Code its code intelligence and analysis.